**Halfway through a long job in our Slack channel, Claude posted "I hit API rate limits." I really don't want to re-explain the whole task. How do I get it going again?**

You won't need to re-explain it, because the work isn't lost. This Claude Tag message means the Claude API rate-limited your organization's traffic partway through the turn. Either wait for the automatic retry, or wait a moment and mention Claude in the same thread, and it picks up where it stopped.

Once the retries run out, the message changes to "I hit API rate limits and stopped after retrying. Wait a moment, then mention me to continue." At that point, pause briefly and mention Claude in that thread.